**A large-file setting nobody remembers adding**

Sun-hee, a machine learning engineer, keeps model assets in Git LFS. Starting `claude --worktree` fails with a message of this form, naming `lfs.standalonetransferagent` as the key:

```
Git was not run: the repository's own git config sets <key>
```

Claude Code shows this while creating a worktree, a separate working directory for a session. The named key is one that points Git LFS at a program to run, such as `lfs.customtransfer.<name>.path` or `lfs.standalonetransferagent`.

What Sun-hee does depends on whether she recognizes the setting. If it is hers, she moves it to her global git config. If she doesn't recognize it, she removes it from the repository's git config, since a tool or checkout she doesn't trust may have written it. Either way, she retries once the key is gone from the repository's config.